# Design note: planning releases of a plugin in the Claude plugin directory

**Context.** Our plugin is going into the Claude plugin directory. This note records how the developer portal's automated checks shape our release process after the first submission.

**Scans recur.** The directory follows a branch or tag of our repository. Whenever it picks up a new commit from there, it runs a scan, which repeats the checks on the plugin's files and adds a security scan. Results are posted on the plugin's page in the developer portal, so whoever cuts a release will look at that page afterwards.

**Holds can recur too.** A finding labeled **Policy hold** has the result "Held for a reviewer". It allows submission and does not mean that the plugin was rejected, but the held version can't go live until an Anthropic reviewer has read it. Getting one version through does not settle the matter, because the scan can raise the identical hold on each later version. Our schedules will allow for that review.

**Lower-severity findings.** A Warning appears in the report and can be left as it is when we submit. A Note supplies information and calls for no fix, so it gets no ticket.

**Policy is tracked separately.** The plugin pre-submission checklist deals only with the automated checks. All plugins in the directory must additionally follow the Anthropic Software Directory Policy, and that obligation holds even where a Warning was left unfixed. We will read each release against the policy as a step of its own.